**Three block types to strip ahead of the final handover**

After a mid-stream refusal on the Claude API, the declining model's ordinary text stays in the history, but its reasoning and any text it placed between tool calls are removed. In plain Python, with `before` holding the blocks ahead of the last `fallback` block:

```python
drop = {"thinking", "redacted_thinking", "connector_text"}
before = [b for b in before if b["type"] not in drop]
```

Tool-call blocks have separate rules. In server-side fallback (beta), the between-tool text is the `connector_text` block, and `text` blocks are never removed.